Claude Code's spinner token count reports the output of a single turn, so it won't agree with two other token figures. The `Usage by model` output figures in the Session block of `/usage` total the entire session instead of one turn. The token count added by verbose mode measures how large your context is, which is a different quantity from what the current turn has produced.